**Q: Can Claude work with my Microsoft stuff, or do I need to pay for a business plan first?**

No particular plan is required. The Microsoft 365 connector is available on every Claude plan: Free, Pro, Max, Ultra, Team, and Enterprise. It lets Claude search, analyze, and act on information across SharePoint, OneDrive, Outlook, and Teams, using the access your own Microsoft 365 account already has.

What you can reach depends on the kind of Microsoft account. A work or school account covers all four services, but your organization has to set up the connector first. A personal Microsoft account connects Outlook and OneDrive only, and it works on Free, Pro, Max, and Ultra plans.